**We build on the Claude API through the Console and want to automate plugin uploads. Can our account call the Plugins API?**

No. A Claude Platform organization, meaning one managed through the Claude Console, has no access to the Plugins API. The API is offered only to Claude Enterprise organizations, and that limit covers Create Plugin Version (`POST /v1/organizations/plugins/{plugin_id}/versions`), the endpoint that uploads a new version of an organization-owned Plugin.

A second exclusion applies as well: organizations with HIPAA readiness enabled can't use the Plugins API either. So the calling organization has to be a Claude Enterprise organization without HIPAA readiness turned on.